**Why project files end up in Documents**

Project files that sit in the Documents folder can be synced by a user's personal iCloud or OneDrive account. Claude Desktop on third-party (3P), from version 20.24353.0 on, puts them there if `~/Documents/Claude` is the only workspace folder the administrator has allowed. The fix is to add `~/Claude/Projects` to `allowedWorkspaceFolders`. Two cases stay in Documents regardless: projects whose files are already there, and new projects created by a user whose **Storage folder** is set to `~/Documents/Claude`.